**Anatomy of a cost request, line by line**

Here is a complete call to the cost endpoint of Anthropic's Usage and Cost API. That API is legacy and serves Claude Console organizations; Anthropic points new integrations to the Usage and Cost Analytics API, which is in beta.

```bash
curl "https://api.anthropic.com/v1/organizations/cost_report?\
starting_at=2025-01-01T00:00:00Z&\
ending_at=2025-01-31T00:00:00Z&\
group_by[]=workspace_id&\
group_by[]=description" \
  -H "anthropic-version: 2026-10-21" \
  -H "x-api-key: $ANTHROPIC_ADMIN_KEY"
```

**The path.** `/v1/organizations/cost_report` returns service-level cost breakdowns. Three kinds of cost are tracked there: token usage, web search and code execution. Priority Tier costs are excluded because they are billed under a different model.

**The two timestamps.** `starting_at` and `ending_at` bound the period being reported. Within that period, costs are aggregated into time buckets, which are fixed intervals, and a day (`1d`) is the only bucket size this endpoint has.

**The repeated parameter.** `group_by[]` appears twice on purpose. Each occurrence adds one dimension, so this request splits costs by workspace and by description together. Workspace and description are the two groupings on offer. The `description` grouping also adds parsed fields to the response, such as `model` and `inference_geo`.

**The headers.** `anthropic-version: 2026-10-21` sets the API version, and `x-api-key` carries Admin API credentials, held here in the environment variable `ANTHROPIC_ADMIN_KEY`. A key scoped to a single workspace does not work.

**What comes back.** Costs are in USD, written as decimal strings in cents, the lowest unit. A returned value of `"4200"` means $42.00, and code that treats it as dollars overstates spending a hundredfold.